Supported models for MCP tunnels on Claude Platform (research preview; MCP is Model Context Protocol), grouped by series:

- The 5-series entries are `claude-fable-5-2`, `claude-fable-5-1`, `claude-fable-5`, `claude-mythos-5-2`, `claude-mythos-5-1`, `claude-mythos-5`, `claude-opus-5-6`, `claude-opus-5-5`, `claude-opus-5`, `claude-sonnet-5-6`, `claude-sonnet-5-5`, `claude-sonnet-5` and `claude-haiku-5-5`.
- The 4-series entries are `claude-opus-4-8`, `claude-opus-4-7`, `claude-opus-4-6`, `claude-opus-4-5-20251101`, `claude-sonnet-4-6` and `claude-haiku-4-5-20251001`.
- `claude-mythos-preview` is supported too.